**Fields of `download_completed` (Claude Messages API)**

A `download_completed` entry in the `state_changes` array of a `browser_state` block describes a file download that finished during a browser toolset call. It has `download_id` and `url`, plus two optional fields. `size_bytes` is the completed download's size, with a minimum of 0. `path` is where the executor saved the file on its own filesystem, and it is included only when another tool in the same environment can read the file at that path.

```json
{
  "type": "download_completed",
  "download_id": "d2",
  "url": "https://example.com/sales.csv",
  "path": "/downloads/sales.csv",
  "size_bytes": 20480
}
```